A teaching assistant built a grading helper for claude.ai, then lost the laptop holding the original files. He asks the department's systems administrator whether the copy he uploaded can be recovered.

The administrator can fetch it with the Claude API's Download Plugin Version Archive endpoint:

```
GET /v1/organizations/plugins/{plugin_id}/versions/{version}/content
```

It downloads one Plugin version's `.zip` archive exactly as stored, so the assistant gets back the archive held for that version. The path names both the Plugin and the particular version wanted.

One condition is worth knowing before making the call. Plugins live either in the organization's own plugin marketplaces or in members' personal ones, and downloads of Plugins from members' personal plugin marketplaces can be recorded on the Compliance API activity feed. If the grading helper sits in the assistant's personal marketplace, this download may appear there.